**`source` and `title` come back as you sent them**

`source` and `title` in a `search_result_location` citation repeat the values from the `search_result` block in your Claude Messages API request, so an interface can print attribution from the citation alone. Their types differ: `source` is always a string, such as a URL or `kb://article-1234`, while `title` is a string or null. This Python line falls back when the title is null.

```python
label = citation["title"] or citation["source"]
```